**Unique `redirect_uri` per issuer: rejected in SEP-2468**

A unique `redirect_uri` per issuer is an OAuth defense against mix-up attacks that the Model Context Protocol (MCP) proposal SEP-2468 (2026-03-25) considered and rejected. With Client ID Metadata Documents (CIMD), the recommended registration approach, it is not possible, since those documents are static and cannot enumerate every issuer. With Dynamic Client Registration (DCR) it is technically possible, but it is operationally expensive, and DCR's drawbacks in MCP deployments make it undesirable to depend on for a security property. RFC 9207's `iss` parameter works uniformly across registration approaches.